**Q: I stream browser mic chunks to Zoom Scribe. The first one transcribes perfectly, then the rest come back blank. Is Scribe's language model just bad at short audio?**

The model is not the first suspect. The Zoom plugin's Scribe troubleshooting guide, in anthropics/knowledge-work-plugins, advises treating browser microphone pseudo-streaming as a file-container problem first, not a Scribe-language-model problem.

Your symptoms match its description: chunk 1 transcribes normally, chunk 2 onward returns empty or much weaker text, and auth and request flow still look healthy. The likely cause is that the browser emitted a valid first container chunk, but later `MediaRecorder` timeslice blobs were partial WebM/Opus clusters without fresh container headers.